**Saving a `.env` file from a Claude Desktop worktree**

A gitignored file such as `.env` can disappear along with the Git worktree that holds it. The worktree is the isolated project copy that a Claude Code session in Claude Desktop's Code tab can run in, and Desktop doesn't treat ignored files inside it as changes. Put a copy somewhere outside the worktree ahead of time. The event that puts these files at risk is archiving the session, after which Desktop can delete the worktree.